**Where the Claude Office add-in keeps user data**

The Claude Office add-in stores chat history, uploaded skills, MCP registrations, memory and settings in browser storage on the user's own machine. According to the README of Anthropic's `claude-for-msft-365-install` plugin, Anthropic does not back up this data and cannot restore it into the add-in. The plugin provides export scripts for making a copy of it.